**Q: I've written NCRs for years, and when I can't find the spec I put in the tolerance we normally hold so the report isn't stuck. The claude-for-manufacturing plugin would accept that, wouldn't it?**

It would not. The plugin's contract for the nonconformance report (NCR) says, "Never invent a requirement." When the requirement genuinely cannot be located, the report does three things: it sets `requirement_not_locatable: true`, it leaves `requirement_cited` null, and it is flagged as blocking. The contract calls that result "a complete and honest outcome" and says an asserted requirement is not one. A tolerance entered from habit, with no located document behind it, would be an asserted requirement, so the report is meant to stay blocked instead.